When the goal is an answer to a data question, whether a quick lookup or a full analysis, the command to type is `/analyze`. Understanding a dataset's shape, quality and patterns by profiling and exploring it is the job of `/explore-data`. Optimized SQL for the user's own dialect, written with best practices, comes from `/write-query`. These three slash commands belong to the Data Analyst plugin in Anthropic's anthropics/knowledge-work-plugins repository.